During a working group call for the Model Context Protocol (MCP), a developer named Owen wants to ask a peer from another vendor what discount they give large customers and where prices in the industry seem to be heading. He thinks of it as small talk.

The MCP Antitrust Policy forbids it. In Project Meetings, which are project-related or sponsored meetings, conference calls and other forums, participants must not, in fact or appearance, discuss or exchange information on an individual company's current or projected prices, price changes, differentials, markups, discounts, allowances, or terms and conditions of sale, including credit terms. Data that bear on prices, such as profits, margins or cost, are covered too, and so are industry-wide pricing policies and price levels. Both of Owen's questions fall under this rule, so he leaves them unasked.